**When no OAuth client has to be created by hand**

Some identity providers let an application enroll itself as an OAuth client, a capability called dynamic client registration. If the provider behind a remote managed MCP server supports it, Claude Desktop handles enrollment separately on every device at the user's first sign-in. The administrator has no client to create at the provider and no client ID or other field to enter. The matching choice in the server's **OAuth** menu is **Auto-register (dynamic client registration)**.